Legal Soft used Micro1's Claude-powered technical interview platform to reduce its interviewing team from 33 staff members to 12, according to Anthropic's article "Building AI agents for startups," published November 3, 2025. It kept up 10,000 candidate screenings a month. Anthropic reported savings of over $400,000 annually in recruitment costs and a 30% improvement in EBITDA margins (EBITDA is earnings before interest, taxes, depreciation and amortization).